Cooks using a command-line recipe scaler see a dump of Python objects where the agent's instructions should be, because the script calls `print(event)` on whatever comes in. They want readable sentences that appear while the agent works.

In a Claude Managed Agents stream, the agent's reply arrives in `agent.message` events. Each one has a `content` list of blocks, and the words sit in `block.text` on blocks whose `type` is `"text"`.

```python
with client.beta.sessions.events.stream(session_id=session.id) as stream:
    for event in stream:
        if event.type == "agent.message":
            for block in event.content:
                if block.type == "text":
                    print(block.text, end="", flush=True)
```

The type check skips any block that is not text. Passing `end=""` keeps Python from adding a line break after every block, and `flush=True` writes the text to the terminal immediately. A complete loop also watches `session.status_idle` and `session.status_terminated` to know when to stop.